If you work in Claude Code's fullscreen mode and want to see the individual items filling your context window, for example to confirm that a particular memory file or skill description loaded, the default report won't spell them out. Fullscreen mode makes `/context` collapse its per-item breakdown. The expanded version is available by running `/context all` instead.